**Q: Why do long answers from Claude Code take longer and cost more?**

The model doesn't produce a whole answer at once. As Lydia Hallie's July 7, 2026 article on Claude Code explains, a language model predicts one token (a piece of text), appends it to the sequence, and runs the whole computation again to get the next one. A 200-token response therefore takes 200 separate passes through the weights, the model's fixed parameters, and the sequence grows by exactly one token per step. According to the article, this loop is where most of your wait time and output cost come from.